**How to load skills from a GitHub repository into a Claude Managed Agents session (Python)**

These steps use the Python SDK with Claude Managed Agents, which is in beta. Skills are directories of instructions and supporting files that an agent uses when they are relevant to its task.

1. Commit each skill at `.claude/skills/<skill-name>/SKILL.md`. The `.claude` directory must be at the repository root, and each skill gets exactly one directory level beneath `.claude/skills`. For example, a release skill lives at `.claude/skills/release-process/SKILL.md` and can carry a helper at `.claude/skills/release-process/scripts/run_checks.sh`.

2. Use a cloud sandbox. Discovery of repository skills happens there, and self-hosted sandboxes have no support for GitHub repository resources.

3. If the repository is private, prepare a personal access token that can reach it. It goes in `authorization_token`, the same way as for any other repository mount.

4. Create the session with the repository among its resources. Here `agent` and `environment` are objects created earlier:

```python
import anthropic

client = anthropic.Anthropic()

session = client.beta.sessions.create(
    agent=agent.id,
    environment_id=environment.id,
    resources=[
        {
            "type": "github_repository",
            "url": "https://github.com/org/repo",
            "mount_path": "/workspace/repo",
            "authorization_token": "ghp_your_github_token",
        },
    ],
)
```

The `mount_path` line can be dropped. Without it the repository is placed at `/workspace/<repo-name>`, which for this URL is the same `/workspace/repo` written out above.

Developers working in other SDK languages will see different spellings. Java and PHP use `mountPath` and `authorizationToken`, while C# and Go use `MountPath` and `AuthorizationToken`.